A limit of 250 characters on each skill description in the `/skills` listing was introduced to reduce context usage in Claude Code. The same release trimmed tokens in two other places: raw file content brought in by an `@` mention was no longer JSON-escaped, and the Read tool adopted compact line numbers while deduplicating unchanged re-reads. It also put the `/skills` menu in alphabetical order. All of these changes shipped in Claude Code 2.1.86.